`axt-verify` checks an organization's Access Transparency transparency log, the beta, append-only record of Access Transparency events that Anthropic serves through the Compliance API. Anthropic publishes the tool as open source at https://github.com/anthropics/axt-verify. It needs `ANTHROPIC_COMPLIANCE_ACCESS_KEY` and exits with status `2` without it. The `--save FILE` flag writes the checkpoint (the signed commitment to the log's entries) that a run verified, and `--from FILE` on a later run makes the log prove that it still extends that checkpoint.